**Q: I heard Claude in Slack can now get at my own stuff, not just what the channel has. Is that real, and when did it happen?**

Yes. On September 24, 2026, Anthropic posted an entry in its Claude changelog announcing that Claude Tag (beta) can use your own connectors for a request you make in a Slack channel. Connectors are the links that let Claude reach a tool such as your calendar, your drive, or your accounts in the CRM. The feature was labeled as a beta, and it applies to requests that you make yourself. Other people in the channel cannot use your connectors.